One arrangement, one approval, one organization and one person: a vendor on Claude Platform needs these when its customers are to ask Anthropic directly for zero data retention (ZDR). The person is an admin able to accept terms in the Verification Portal. The organization is the one that creates user profiles and links. The approval comes from Anthropic and covers the vendor's own company for Enterprise Frontier Safeguards. The arrangement, which must be on the organization that serves those customers, is the Legacy ZDR arrangement.